Rule out five things first: the **Beta token**, a Tunnels API key, a cluster, a host and an Owner's account, each of which has a dedicated response. For anything else that could be exposed on a Claude Enterprise research preview MCP tunnel showing a Beta token or "Use connect tokens for this tunnel", ask whether a compromise case fits. If one does, the compromised MCP tunnel procedure is the one to use. If none does, respond with the standard steps for a leaked token.